`mcp__memory`, as an entry in the `disabledBuiltinTools` setting, took on a new meaning in Claude Desktop v19.9903.0 (2026-12-10) for third-party (3P) deployments. It began turning off Claude's memory outside Code. The effect is not limited to new entries: one that an administrator already had in order to block an MCP server named `memory` does the same.